**Claude in Chrome improvements in Claude Code 2.1.319**

Claude in Chrome was improved in two ways in Claude Code 2.1.319. After a brief disconnect, it waits up to 6 seconds for the session's own browser to return before picking another. In addition, results from `javascript_tool` of up to 60,000 characters stay in the conversation instead of being saved to a file.